An order's list of line items can have its elements described in the schema for Claude structured outputs, while a plain list of strings or integers cannot. In the Claude PHP SDK, `string[]` and `int[]` come out as `{"type":"array"}` with nothing constraining the elements. An `items` schema requires the elements to be a nested `StructuredOutputModel` class, say `LineItem`. Declare that element type with the docblock `/** @var LineItem[] */` or with the attribute `#[Constrained(itemClass: LineItem::class)]`.